SEP-2260, the Model Context Protocol (MCP) proposal created 2026-02-16, described its timeline role as public notice. It announced that `roots/list`, `sampling/createMessage` and `elicitation/create` requests must be associated with a client request, and it did so ahead of future protocol versions that will not be compatible with standalone server-initiated requests. The proposal has reached Final status and is preserved as a historical record, with the current specification as the authoritative reference.